# Troubleshooting Search Results and Citations in the Claude API

These entries apply to apps that send documents to Claude as `search_result` blocks, either after searching first or in reply to a search tool that Claude calls.

## The API returns an error for a request with several search results

Check the `citations` setting on each block. Mixing search results that have citations enabled with search results that don't causes an error. In Python, every block should include:

```python
"citations": {"enabled": True}
```

## The answer contains no citations

Claude cites only those search results that have citations enabled, so verify that setting first. Then check where the app looks. The answer comes back split into text blocks, and the citations sit in a `citations` list on each text block that uses a search result. Go through all the text blocks to collect them.

## The tool reply mixes a note with the search results

When Claude calls the app's search tool, the app answers with a `tool_result` (the block that carries a tool's output) in another user message and sends the conversation back to Claude. That `tool_result` holds one `search_result` block per document found and can't hold anything else. Remove any text placed next to the search results, such as a summary line like "Found two articles."

## Answers are slower since Claude was given a search tool

This follows from how the tool works. Each search that Claude requests needs another request to deliver the results, so even a single search takes two requests instead of one. The wait is worthwhile for a feature such as a support chat that fields questions about anything, where Claude might search for returns and then for the warranty. For a feature limited to one topic, searching first needs only one request.